Gareth farms sheep and rarely talks about how he feels. He has had a helpline number from Claude's crisis support banner on his screen for an hour. He has typed it in twice and deleted it, afraid he'll freeze or be pressed into telling everything.

Nerves before contacting a crisis helpline are common, and helplines understand that. Responders won't push Gareth to share more than he is ready to. He controls the pace of the conversation and how deep it goes.

A simple first sentence can get him started, such as "I'm feeling nervous about this call." There is no script to follow and no special preparation needed. Many helplines also offer text or online chat if either feels more comfortable than speaking.